Code that reads a Messages API response from Claude should expect content other than answer text. The reasoning is kept apart from the answer, in blocks that involve summaries and signatures and that can arrive in a stream. To continue a conversation, the application returns them unchanged, empty ones included, by adding the whole response to `messages`. These are thinking blocks and redacted thinking blocks. In Python, with `first` as the earlier response:

```python
messages.append({"role": "assistant", "content": first.content})
messages.append({"role": "user", "content": "What if the coupon is $30?"})
```